**Reporting output size and the reason it ended**

*For a long-form generator on `claude-opus-5-6`, I want max output plus a note on how many tokens came back and why it stopped. Python SDK sample, please.*

Request a large `max_tokens`, match on `response.stop_reason`, and read the count from `response.usage.output_tokens`:

```python
response = client.beta.messages.create(
    model="claude-opus-5-6",
    messages=[{"role": "user", "content": prompt}],
    max_tokens=20000,
)

count = response.usage.output_tokens
match response.stop_reason:
    case "model_context_window_exceeded":
        print(f"{count} tokens (context limit reached)")
    case "max_tokens":
        print(f"{count} tokens (max_tokens reached)")
    case _:
        print(f"{count} tokens (natural completion)")
```

On the Claude Messages API, `model_context_window_exceeded` means that the context limit was reached, and `max_tokens` means that you got exactly the tokens you requested. This code treats every other value as natural completion. The value 20000 stays below about 21k, above which the Anthropic Python SDK requires streaming. Requests that enable Resumable Messages (beta) follow that feature's steps for both truncation reasons.